**There's an entry called "claude.ai Claude Docs" in my `/mcp` list in Claude Code. I never added it, and our Owner says they didn't either. Aren't connectors always added by someone?**

Not always. Anthropic provides some connectors (MCP servers that come through claude.ai) itself, without you or an Owner adding them. Claude Docs is one of these. On accounts where Claude Docs is available, `/mcp` lists `claude.ai Claude Docs` with no setup at all. Claude uses it when you ask for a document meant for other people.

If you don't want it, this connector can be turned off on its own, leaving your other claude.ai connectors in place.